**Briefing: telemetry, login and feedback in the TRES Finance plugin**

*Subject.* The TRES Finance plugin for Claude Code, which supports blockchain accounting, ledger management and transaction analysis and bundles an MCP connector to TRES Finance.

*Telemetry.* According to the plugin's README, it collects "no usage telemetry". Three things are named as untracked: which skills a user invokes, which MCP tools a user calls, and who the user is. No analytics events are sent. The statement comes with a condition about the future. Usage analytics may be reintroduced in a later release as an explicit opt-in, and the README says that such a change would be disclosed both in the README and in the plugin description before it ships.

*Login.* No API token is required. When the connector is enabled for the first time, a browser window opens for the TRES Finance account login, and OAuth completes authentication automatically.

*Connector data.* The TRES Finance privacy policy, at https://tres.finance/privacy-policy/, governs the data that a user exchanges with the bundled connector.

*Feedback.* Users send comments from inside Claude Code with the `tres-request-skill-update` skill. It takes bug reports, feature requests, skill improvements, ideas for new skills, MCP issues and positive feedback about any part of the plugin. The skill helps the user phrase the feedback so that it is clear and actionable, then saves it via the TRES MCP for the team to review.